**Seeing a Claude Code agent's default repositories after a change**

When an update changes the repositories a Claude Code agent uses by default, the Compliance API feed (`GET /v1/compliance/activities`) shows the resulting list in a `ccr_agent_updated` activity. Only scheme, host and path of each URL are kept; query parameters and credentials never appear. The list stops at 100 entries, so check `default_source_urls_truncated` to learn whether more were granted. Updates that left the repositories alone do not populate the list. The field holding it is `default_source_urls`, and the same name shows up in `updated_fields` when the repositories changed.